**Q: Since cash-flow-snapshot only reads data, I'd guess it doesn't stop to ask my permission before building the forecast. Correct?**

Correct. The cash-flow-snapshot skill in Anthropic's small-business plugin is read-only, so it has no approval gate (a pause for the owner's sign-off) before generating the forecast. It does require a reminder after delivery, worded this way:

> "This forecast is based on [sources listed]. It is not a substitute for accounting advice — verify with your bookkeeper before making financing decisions."

The bracketed part is filled with the sources that fed the forecast, so the owner knows what the numbers rest on.